Can two agents on different session threads work on the same files? When both belong to one workflow run in Claude Managed Agents (beta), meaning one execution of an agent-written program that coordinates many agents, they can. Threads are separate, one per agent, but files are shared across the run. The shared location is the sandbox that belongs to the session.